**I'm fairly sure every multi-agent feature in Claude Managed Agents is opt-in. Correct?**

Only the advisor is. Within a `multiagent` config of type `multiagent_20261001` on an agent (Managed Agents beta, `anthropic-beta: managed-agents-2026-04-01`), the three members have different defaults. `workflows` and `subagents` default to enabled, while `advisor` defaults to disabled. If you don't want workflows or subagents, you must disable them yourself.

This config, for instance, turns subagents off explicitly, leaves workflows on by default and leaves the advisor off by default:

```json
"multiagent": {
  "type": "multiagent_20261001",
  "subagents": { "type": "disabled" }
}
```

Opting in to the advisor takes more than flipping its type. An `advisor` set to `{"type": "enabled"}` requires a `model` as well.